A freelance developer named Tomasz has been hired by a bicycle repair chain to add customer support to its Android app. He knows he needs separate objects for text conversations, video calls and call-back bookings, but he cannot tell where those objects come from.

In the Android Contact Center examples of the partner-built Zoom plugin (GitHub repository anthropics/knowledge-work-plugins), every service comes from one entry point, `ZoomCCInterface`, which has a getter for each kind:

```kotlin
val service = ZoomCCInterface.getZoomCCChatService()
```

```kotlin
val service = ZoomCCInterface.getZoomCCVideoService()
```

```kotlin
val service = ZoomCCInterface.getZoomCCScheduledCallbackService()
```

The first returns the chat service, the second the video service and the third the scheduled callback service. The chat, video and scheduled callback patterns in those examples each open with the matching getter, so Tomasz starts each feature by picking one and then calls `init` on what it returns.